**The cost trade in programmatic tool calling (Claude API)**

Programmatic tool calling, in which Claude invokes tools from code using the code execution tool (`code_execution_20260120` or later), exchanges a small fixed overhead for large savings. The overhead consists of container startup and script generation. The savings come from tool-result tokens and model round trips. Whether the exchange is worthwhile depends on workload shape. A developer who is unsure should take a representative sample of traffic and measure billed input tokens with and without `allowed_callers`, the tool field that permits calls from code, before enabling the feature broadly.